**Ending Claude's turn versus blocking a tool call in Claude Code**

Two different outcomes are easy to confuse in a Claude Code `PreToolUse` hook, the hook that runs before a tool call. Preventing the call itself takes `permissionDecision: "deny"`. Making Claude finish its turn once the hook has run is a separate setting that leaves the call unblocked, so a hook wanting both results returns both. Within a subagent, the turn-ending setting halts that subagent alone. It is the JSON field `continue`, whose default of `true` you change to `false`.